Resending the entire conversation, with no thread, is how a developer reaches a fallback model that the Claude API passed over. Such skipping might occur in the server-side fallback beta (the feature that retries a refusal on a different model) when the request is on a message thread. If no thread is involved and the refusal still wasn't retried, look for a schema: certain cases of structured outputs and strict tool use receive no fallback.